When each team writes its meeting documents on its own, with no connection between them, tying related work together or picking up where a previous conversation left off becomes nearly impossible. Kevin Jacyna and Ali Haghani saw the arrival of AI models as an opening to fix this by transforming scattered discussions into structured, actionable knowledge for the whole organization. The company they founded to pursue that opportunity, as Anthropic's case study recounts, is Circleback.